Aiko, a freelance copywriter, has three rough subjects from a client who sells home coffee gear: grinders, filters and descaling. The client wants to know which web pages to commission, and in what order.

Going from rough subjects to ranked page ideas is what `semrush-keyword-research` is described as doing. This skill belongs to Semrush Skills - Automations.app, a Claude marketplace plugin for planning Semrush SEO (search engine optimization) workflows.

The listing gives it three tasks. It plans research in the Semrush Keyword Magic Tool, it filters keywords by intent and relevance, and it turns seed topics into prioritized page opportunities. Seed topics are the starting subjects, such as Aiko's three, and intent is what a searcher is trying to accomplish. Because the end result is prioritized page opportunities, it answers her client's question about which pages come first.